`compact-2026-09-04` is the beta header for on-demand compaction, the Claude API feature that returns a conversation summary as a signed `compaction` block. The header is needed on the request that asks for the summary. It is also needed afterward, on every later request whose messages contain that signed block. In the Python SDK it is passed to `client.beta.messages.create` like this:

```python
betas=["compact-2026-09-04"]
```